One way of running Claude Code can be covered under Anthropic's Business Associate Agreement (BAA) even though its sessions never receive the HIPAA configuration that a Claude Enterprise organization has applied. The coverage comes from zero data retention (ZDR) being enabled for a Claude Console organization. Without ZDR there, the same setup still works but is rated Not covered, and protected health information must stay out. The setup is Claude Code used with an API key from that Claude Console organization.